**Numbers that govern a redeploy of self-hosted Claude Managed Agents**

Returning to an older release of self-hosted Claude Managed Agents involves a small set of limits and waits.

| Number | Where it applies | Meaning |
| --- | --- | --- |
| 7 days | Docker Compose | Default idle cleanup limit when `.env` has no `CMA_SANDBOX_WORKSPACE_KEEP` line |
| 2 minutes | Docker Compose | Default wait before stopping sandboxes |
| `6Gi` | Kubernetes | Current server memory limit, unless changed |
| 512 MiB | Kubernetes | Thread size above which a session ends permanently under the old chart's 4 GiB limit |
| `2m`, `90s` | Kubernetes | Timeouts for dispatcher pods and server pods to be deleted |
| 200,000 tokens | 0.16.x or earlier | History above which a Claude Haiku 4.5 session ends permanently at its next turn |

The 7-day limit on idle `/workspace` files is avoided with `CMA_SANDBOX_WORKSPACE_KEEP=0` in both releases' `.env` files. A terminal value overrides that `0`, so it is unset as well.

The Compose wait lets idle sandboxes save memory store files. It equals `CMA_SANDBOX_MAX_IDLE` in the new `.env` plus 1 minute, so a 5-minute setting means waiting 6.

The 512 MiB risk explains why a Kubernetes redeploy begins by copying the running limit into `server.resources.limits.memory` in the old server values file.

The `2m` timeout follows scaling each environment's `cma-dispatcher` to `--replicas=0`. The `90s` timeout comes later, after the sandbox pods are deleted and the server Deployment in `cma-server` is scaled to zero.

Release 0.16.x or earlier can also lose session files when it starts. Needed tasks are finished and files copied beforehand, since recovery works only on Docker Compose.